A security analyst at a verified organization might send a network diagram along with pages of log text and ask for a written explanation. The model has to take images and text as input, and it answers in text alone. Up to 128K output tokens can come back on the synchronous Messages API, and the context window is 1M tokens. Those are the specifications of Claude Mythos 5.